The linked-project option on Claude Models on Google Cloud (Google managed) avoids creating a new project for requests that shouldn't get zero data retention (ZDR). It is available before you accept the Platform Zero Data Retention terms. Ask your Anthropic account team to keep ZDR off the linked project that those requests use. The whole project must then meet the 30-day retention requirement of its models. Accept the terms only after the team confirms.